**Code patterns that worked on Claude Mythos 5 and need another look**

Four patterns in Messages API code deserve a search before an upgrade: a forced `tool_choice` (`any` or `tool`), edits to earlier conversation turns, a `computer_20251124` tool entry, and an advisor tool (beta) pointing at an older model. Forcing now gets a 400 error, edits invalidate thinking blocks, the old computer tool gives way to `computer_toolset_20260801` (it errors everywhere except Amazon Bedrock), and only `claude-fable-5-2` or `claude-mythos-5-2` can advise. These match the Claude Fable 5 to 5.2 migration and apply as written to Claude Mythos 5.2, available to verified organizations.